The Claude Partner Portal is a login area for partners who are already working with Anthropic. Once logged in, a partner can access resources, templates and playbooks. Anthropic lists the Partner Portal on its Claude partners page, claude.com/partners, separately from the application for organizations that want to join the Claude Partner Network, its program for partners building an enterprise AI practice.